**Download artifacts…** in the standalone Claude Science app saves the files Claude created in one project, and it needs access to the app. Open the project, select its name, choose **Download artifacts…**, check the files you want, and select **Download**. Hidden files start unchecked. The resulting zip holds the newest version of each file, without comments. Files you uploaded are saved from **Files** by choosing **Download** in the file's menu. For an older version, marked "(old)," open the file, move to it with the arrows next to the version number, like v3, and select the **Download** icon. Repeat for each project and each version.